**Who or what scores a prompt's output?**

Three kinds of evaluator can score a model's output during prompt evaluation: a program, a second AI model, or a person. When custom logic does the checking, it is called a code grader. When another AI model judges quality, it is a model grader. Manual review and scoring by people is human grading. For comparing two versions, the Claude with Amazon Bedrock course on Claude Academy names the model and human types.